# Code Review: A Shell Helper for the Get Skill Endpoint

A teammate submitted this bash script, which fetches a skill from the Claude API's beta Get Skill endpoint (`GET /v1/skills/{skill_id}`) and uses `jq` to read the JSON:

```bash
if [ ${#SKILL_ID} -ne 32 ]; then
  echo "bad skill id"; exit 1
fi

body=$(curl -s https://api.anthropic.com/v1/skills/$SKILL_ID \
    -H 'anthropic-version: 2026-10-21' \
    -H "Authorization: Bearer $ANTHROPIC_API_KEY")

if [ "$(echo "$body" | jq -r '.source')" = "custom" ]; then
  echo "custom skill"
fi
```

**Comment 1: remove the length check.** The author counted characters in the sample ID `skill_01JAbcdefghijklmnopqrstuvw`. The `skill_id` path parameter, the only one the endpoint takes, is a string that uniquely identifies the skill, and the format and length of IDs may change over time. A fixed length could reject valid IDs later.

**Comment 2: `source` is an object.** In the example 200 response it reads `{"type": "custom"}`, so the comparison needs `.source.type`. The top-level `.type` is a separate field whose example value is `"skill"`. If the script later prints `created_at` or `updated_at`, expect timestamps such as `2024-10-30T23:58:27.427722Z`.

**Comment 3: report errors.** Get Skill can fail with `claude_code_key_creator_not_member` or `organization_on_hold`. Each has HTTP status 400 and is found at `error.details.error_code` in the body. The general HTTP errors that apply to any method are possible too.

The revised ending:

```bash
code=$(echo "$body" | jq -r '.error.details.error_code // empty')
if [ -n "$code" ]; then
  echo "Get Skill failed: $code"; exit 1
fi

if [ "$(echo "$body" | jq -r '.source.type')" = "custom" ]; then
  echo "custom skill"
fi
```

This version catches only errors that carry that code, so a check of the HTTP status is still needed.